Tenants chatting with a property-management assistant sometimes report a leak ten messages in, and only then does the app need its maintenance-ticket server. The developer wants Claude Opus 5.6 to pick up that server's tools in the running Messages API conversation and is unsure which flags switch this on.

The feature is adding an MCP connector server mid-conversation, which is in beta. The MCP connector gives Claude the tools of a server listed in `mcp_servers`. Two beta headers are required together: `inline-tools-2026-09-15`, which lets a system message define a tool by value, and an `mcp-client` header. For the second, choose either `mcp-client-2026-09-15` or `mcp-client-2026-11-21`. A request should carry just one of them, never both, and the developer should first confirm that the platform serving the app accepts the chosen header.

In the Python SDK, the pair goes to `client.beta.messages.create`:

```python
betas=["inline-tools-2026-09-15", "mcp-client-2026-11-21"]
```